In a wound dressing study, each patient either reaches treatment success or does not. The nurse researcher leading it wants to know how to compare two yes-or-no outcomes, and what to do if very few patients land in one category.

The clinical-trial-protocol skill from Anthropic's anthropics/life-sciences repository calls this a binary endpoint. For a binary primary endpoint, Section 9.4.2 specifies logistic regression:

```
logit(P[success]) = Intercept + Treatment + [Covariates]
```

The protocol reports the odds ratio (OR) with its 95% confidence interval, a p-value from a Wald or likelihood ratio test, the risk difference and the relative risk. The bracketed `[Covariates]` term stands for the trial's own adjustment variables.

An alternative procedure is also listed: a chi-square test, or Fisher's exact test if counts are below 5. That second option covers the researcher's sparse-category case.